On reading calendar times, the Small Business plugin's chain-seams guide from Anthropic says: "Trust the offset in the timestamp, never the wall-clock digits." The offset, a value such as -04:00, is unambiguous. If an event's `timeZone` label sits beside an offset that contradicts it, the guide treats the label as an artifact, and the offset wins.